A ticketing startup discovers that its payments-dashboard token was pasted into a public forum. The same token lets Claude look up refunds from Slack, and the on-duty developer assumes that removing it from Claude's setup closes the hole.

Removal handles only Claude's side. The token is stored as a credential in a Claude Tag Bundle, which keeps secrets that Claude uses with outside services. Deleting it through the Claude Tag API (beta, Claude Enterprise organizations only) ends the access it gave Claude within about a minute. The token itself remains valid at the payments service, where anyone who copied it from the forum could still present it. A leak therefore calls for two actions: delete the Bundle credential, and revoke the secret at the service that issued it.